A long email chain can be reduced to a clear summary or a list of next steps by Claude, right in the inbox, and the tool that does it is Claude for Outlook. This sidebar in Outlook also suits anyone sorting through incoming mail to decide what needs attention. When a reply has to reflect other threads on the subject or the person's schedule, the draft can draw on related threads and the calendar.